**`created_at` follows the earliest retained call**

`created_at` on a Compliance API local session (a Claude Enterprise session on a user's machine) is not a fixed start time. It is the UTC timestamp of the earliest Claude API call still within retention, so it advances as older calls age out. `updated_at`, also UTC, marks the last call and is unaffected until every call has aged out, at which point the session is no longer returned. Integrations that walk the list repeatedly should deduplicate on `id`.